On a build machine for an e-book store, more than one Claude Platform credential has been set up over time. Requests succeed, but the engineer can't say which credential is being picked, and has been removing them one at a time to find out.

Trial and error isn't necessary, because the order is defined. The reference for Workload Identity Federation (WIF), one of Claude Platform's three credential options alongside API keys and interactive OAuth login, sets out a precedence order among credentials. Comparing that order with what is present on the machine shows which one wins.

The WIF reference defines two more things that help with the cleanup. One is the schema for the profile configuration file, against which the engineer can check the file's contents. The other is the layout of the configuration directory, which shows how that directory is meant to be organized.